**Style guide for prompts in our internal Claude tools**

These rules cover tools that call the Claude API with Claude 4.6 or later models.

**Rule 1: Use the verb you mean.** These models are trained for precise instruction following. Asked "can you suggest some changes," Claude will sometimes return recommendations and leave the files alone, even when the requester hoped for edits. Tell it explicitly to act, or tell it which tool to use.

Less effective when edits are wanted:

```text
Can you suggest some changes to improve this function?
```

More effective:

```text
Change this function to improve its performance.
```

```text
Make these edits to the authentication flow.
```

**Rule 2: Be explicit without shouting.** A tool is a function that the application lets Claude call. Older prompts often used capitals to stop a model from ignoring its tools or skills, a problem known as undertriggering. Claude Opus 4.5 and Claude Opus 4.6 respond more strongly to the system prompt than the models before them, and the same emphasis might make them overtrigger, reaching for a tool or skill too often. Rewrite "CRITICAL: You MUST use this tool when..." as the calmer "Use this tool when...".

**Rule 3: Name the design qualities you want in visual work.** Claude 4.6 and later models produce presentations, animations and visual documents with strong instruction following, and the first attempt is usually usable. For the best results, start from this template and fill in the topic:

```text
Create a professional presentation on [topic]. Include thoughtful design elements,
visual hierarchy, and engaging animations where appropriate.
```